**Outreach plugin for Claude: anything for meetings, emails, sequences?**

The Outreach plugin in the Claude marketplace has one tool for each of those three. `fetch_kaia_meetings` fetches Kaia meetings. `emails_search` searches emails. `sequence_search_by_name` finds sequences by their name. As listed, the names are:

```
fetch_kaia_meetings
emails_search
sequence_search_by_name
```

These are three of the 15 tools on the Outreach listing. Sequences have only the name search, with no get-by-ID or external-ID tool listed, unlike prospects, accounts, opportunities and users, which have three lookup tools each.